`{"type": "auto"}` is the `permission_policy` value that enables server evaluation of tool calls in Claude Managed Agents (beta). It fits in three places: a toolset's `default_config` to cover the whole toolset, a `configs` entry to cover one tool, or a custom tool's definition. Agent and MCP toolsets both accept it. In the API no toolset uses it by default. Amazon Bedrock differs: an agent or MCP toolset sent without a policy gets `auto`, or `always_ask` where `auto` isn't available.

```python
{
    "type": "agent_toolset_20260401",
    "default_config": {"permission_policy": {"type": "auto"}},
}
```